**Two Customers Compared: Bolt.new and iGent AI on Claude Sonnet 4's 1M Context Window**

Anthropic's August 12, 2025 announcement that Claude Sonnet 4 supported up to 1 million tokens of context quoted executives from two software development companies. A context window is the amount of material a model can consider in one request.

| | Bolt.new | iGent AI |
|---|---|---|
| Product | A browser-based development platform that integrates Claude | Maestro, a software engineering agent |
| Speaker | Eric Simons, CEO and Co-founder | Sean Ward, CEO and Co-founder |
| Benefit claimed | Larger projects at high accuracy | Greater autonomous capabilities and multi-day sessions |

Simons spoke about code generation. He called Claude Sonnet 4 "our go-to model for code generation workflows, consistently outperforming other leading models in production." With the 1M window, he said, "developers can now work on significantly larger projects while maintaining the high accuracy we need for real-world coding."

Ward spoke about autonomy. His London-based company builds Maestro, described as an AI partner that transforms conversations into executable code. He said that "Claude Sonnet 4 with 1M token context has supercharged autonomous capabilities in Maestro," and that the change unlocked "multi-day sessions on real-world codebases."

The claims measure different things: Simons emphasized the size of a project, while Ward emphasized the length of an agent's session. Ward's account sits close to a use case that Anthropic called context-aware agents. Anthropic said such agents hold context through multi-step workflows and hundreds of tool calls, and can be given full API documentation, tool definitions and interaction histories without losing coherence.